`marketing-monday`, the weekly growth briefing skill in Anthropic's Small Business plugin, can run with any one of three connectors (links to outside business tools): PayPal, Shopify, or HubSpot. Six more each add a layer: Apollo, Clay, Mailchimp, Square, Stripe, and TikTok Ads. When none of these is connected, the skill takes CSV exports and pasted reviews as input, and its competitor scan runs web-native with no connector at all.